**Checking metrics, filtering tables and profiling data quality with Claude**

To find out which business metrics an organization has defined and whether they are healthy, a finance user can ask Claude through a marketplace connector. The same connector supports aggregating and filtering the company's raw finance tables and profiling the quality of the data. These capabilities appear in the listing for Datarails FinanceOS, which connects Claude to consolidated financial data kept in Datarails.